**What's the smallest `max_tokens` value a batched Claude request accepts? My batch got a validation error with 0.**

The minimum is `1`. Each request submitted through the Message Batches API must have `max_tokens` of at least `1`, and `max_tokens: 0` is rejected with a validation error. A value of 0 is used for cache pre-warming, which means writing a prompt cache entry ahead of the request that will use it. That technique isn't supported inside a batch because of timing: batches are processed asynchronously, so an ephemeral cache entry written during batch processing would likely expire before the follow-up request runs. Look through the batch for any request with `max_tokens: 0`, then remove it or raise the value to `1` or more.